**Q: With several tabs open, how do the browser actions in the Claude Messages API know which one to work on?**

The inputs for the browser toolset's `find`, `form_input` and `get_page_text` actions each include a `tab_id` field that names the tab to act on. The field is optional, and its type is string or null. If it is omitted, the action defaults to the active tab.

The three input objects are `BrowserFindInput`, `BrowserFormInputInput` and `BrowserGetPageTextInput`, and `tab_id` is defined identically in all of them. One condition matters for `form_input`: it targets an element by reference, and element references are scoped to the tab that produced them.